**A `workflows` setting with a single pinned agent**

`workflows`, configured as below in Claude Managed Agents (beta), confines a dynamic workflow (a program that runs many agents in the background) to version 2 of one saved agent. Disabling `inline_agents` keeps the workflow from defining agents of its own, and the lone `predefined_agents` entry supplies both ID and version.

```json
{
  "multiagent": {
    "type": "multiagent_20261001",
    "workflows": {
      "type": "enabled",
      "inline_agents": { "type": "disabled" },
      "predefined_agents": [
        { "type": "agent", "id": "agent_01Lm4cV8yQ2tNs7XbKdR5h", "version": 2 }
      ]
    }
  }
}
```

Amazon Bedrock takes only the `coordinator` type, not this one.